**Q: I've built on Anthropic's agent products for a while. Did they design Claude Duet's safety from scratch, or does it sit on earlier work?**

It sits on earlier work, with additions. Anthropic describes two existing layers of protection beneath Claude Duet, its proactive agent. One is the safety training in the Claude model itself. The other is the set of safeguards already found in products like Claude Code and Claude Managed Agents. On top of those, Anthropic added new protections for working across a user's accounts and acting on that user's behalf. The company traces the thinking back to its 2025 framework for safe and trustworthy agents, which puts people in control and treats privacy and secure interactions as basic requirements.